The founder of a small logistics startup has built software that handles returns in a way no existing tool does, and buyers keep comparing it to products it barely resembles. She wonders whether to keep fighting in that market or to name a new one.

The competitive-brief skill in Anthropic's marketing plugin, found in the GitHub repository anthropics/knowledge-work-plugins, frames this as a choice of category strategy and lists four options: create a new category, reframe the existing category, win the existing category, or niche within the category. Her case points toward the first. The skill says that if you do something genuinely different, you should define and own the category. It attaches a caution, calling this route "high risk, high reward." The condition matters: the option is meant for products that are actually different, so she should test that claim before committing.